`CLAUDE.md` is the file in Anthropic's On-Call Kit (anthropics/oncall-kit) that holds the kit's safety rules. The kit is reference code, and a team's fork is expected to diverge from the original as its playbooks grow. The README makes one exception to that drift: it calls `CLAUDE.md` the one file worth diffing against upstream occasionally.